An error was the announced outcome for any script still calling Claude Platform's experimental endpoints to generate, improve, or templatize a prompt once they were removed. The July 17, 2026, notice set the retirement for August 17, 2026, the day access to the Claude Console's legacy Workbench ended. The affected paths were:

```
/v1/experimental/generate_prompt
/v1/experimental/improve_prompt
/v1/experimental/templatize_prompt
```

Together they were called the experimental prompt tools APIs.